`--prune` tells `ant apply` to remove Claude API resources that are still listed in the lockfile, `claude-lock.json`, but are no longer declared in any file. Removal means archiving, except for a skill, which is deleted. Without the flag, the `ant` CLI leaves such a resource in place and prints a warning.

```bash
ant apply --prune
```